A backend programmer is editing instruction text inside a Python orchestrator script and needs to include a snippet of JSON with curly braces. The file is `bedrock_entrypoint.py`, the main orchestrator of Anthropic's archived riv2025-long-horizon-coding-agent-demo, which clones the repo, sets up the environment and spawns `claude_code.py` as a subprocess.

The repository's CLAUDE.md has a warning for anyone modifying this file: JSON braces inside f-strings, Python's formatted string literals, must be double-escaped. An opening brace is written as `{{` and a closing brace as `}}`. CLAUDE.md notes that this escaping has been a source of bugs in the SSM parameter instructions.

So wherever her JSON sits within an f-string in `bedrock_entrypoint.py`, she doubles each of its braces. The edit then needs a Docker image rebuild and push before the running agent uses it.